What does a payer pay in a given geography, and how do rates compare across providers and plans? One Claude Marketplace listing presents its plugin as useful for answering both questions, and also for benchmarking reimbursement rates and sizing markets. That listing belongs to Turquoise, the plugin through which Claude can query the proprietary healthcare pricing data of Turquoise Health.